Can the domains that a client calls be listed ahead of time? In Claude Managed Agents (beta), the answer decides how to configure a vault secret that is swapped into outbound requests. If they can, list them, which is strongly recommended for security since unauthorized hosts then never receive the key. The list goes in `allowed_hosts`, together with `"type": "limited"`. If they can't, use `"type": "unrestricted"`. Either choice is made in the `networking` setting of the `environment_variable` credential.